**A `str_replace` call for a missing colon**

`str_replace`, a command of the Claude API text editor tool, swaps one exact string in a file for another. In an example repair of `primes.py`, `claude-opus-5-6` sends this `input` to `str_replace_based_edit_tool`:

```json
{
  "command": "str_replace",
  "path": "primes.py",
  "old_str": "    for num in range(2, limit + 1)",
  "new_str": "    for num in range(2, limit + 1):"
}
```

Both strings begin with the line's four spaces of indentation and differ only in the final colon. The application then makes the edit and returns the result to Claude.